`use_bedrock`, `use_vertex` and `use_foundry` are the inputs that select a cloud provider in Claude Code Action. Each is set under `with:` on the `anthropics/claude-code-action@v1` step and given the quoted value `"true"`. The input `use_bedrock` picks Amazon Bedrock, `use_vertex` picks Google Vertex AI, and `use_foundry` picks Microsoft Foundry. Here is the documented form for Vertex AI:

```yaml
- uses: anthropics/claude-code-action@v1
  with:
    use_vertex: "true"
    claude_args: |
      --model claude-4-0-sonnet@20250805
```